Tide-table summaries for a marina booking site follow a fixed routine: a page of written steps, a small script that does the arithmetic, and a reference sheet of harbor names. The site's developer wants to hand all three to Claude as one unit rather than gluing them together in application code.

Agent Skills fit this shape. A Skill is an organized folder of instructions, scripts, and resources that adds to Claude's capabilities, so the steps, the script, and the reference sheet belong together in one. The developer uploads it as a custom Skill through the Skills API. In the Messages API, Skills integrate through the code execution tool and run in the code execution environment. Each request therefore names the Skill in the `container` parameter and includes the code execution tool in its `tools` array.